The task timeout is the hard limit on seconds for a Claude API task. It is a stop: the application's code enforces it, and the model has no view of it. Its counterpart is the elapsed time shown to the model, a signal that the model can pace itself to but that nothing enforces. Of the three units a limit can count (tokens, calls and seconds), seconds is the one to choose when a user is waiting for the result.